Gareth's team wants a deployment tool to be available to Claude only during part of a working session, and today they restart the conversation each time the set of tools should change. A Claude Code mod can change the main conversation's tool list in place, on Claude Code v2.1.331 or later.

The mod invalidates the `tool.offer` event:

```js
$.ui.invalidate('tool.offer');
```

Its `tool.offer` hook then returns the offer decision together with the `breakPromptCache` field:

```js
return { isOffered, breakPromptCache: true };
```

Once that happens, the prompt cache starts over, which Gareth should weigh before switching tools often. He also checks that everyone on the team has updated, since versions earlier than v2.1.331 don't support changing the tool list this way.